**Claude Tag stalled-deals prompt**

The stalled-deals prompt in Claude Tag finds deals that are stuck at a stage the user names. A deal, or opportunity, is a sales prospect tracked in a CRM. The prompt is a Slack message like this one:

```text
@Claude which deals are stuck in stage 3, and how long has each been there?
```

In reply, Claude lists the deals stuck at that stage and how long each has been there. A Go-to-market connection on the channel is required.